**Q: What stages would an AI notetaker go through if I built it on the Zoom Meeting SDK for Linux?**

The Zoom plugin's `meeting-sdk/linux` skill covers this under the name AI Meeting Assistant, one of its three production architectures alongside the transcription bot and the recording bot. The assistant starts by joining the meeting and transcribing it in real time. AI analysis comes next. After the analysis, the bot extracts action items, and the last stage generates a summary. In order, that makes five stages: join, real-time transcription, AI analysis, action item extraction and summary generation. The skill points to `concepts/high-level-scenarios.md` for more detail on this scenario.